**Is there an API feature that shows whether an Access Transparency event I exported months ago was later dropped or modified?**

Yes, your organization's transparency log does this. The Compliance API on Claude Platform serves signed checkpoints (short statements that commit to the log's contents) and Merkle proofs. Together they let you verify cryptographically that no Access Transparency event was removed or altered after it was committed to the log.

Two caveats apply before you build on it. The log is in beta, so its endpoints and response shapes can change. Anthropic also provides it for your information only: it is not designed or certified to satisfy any security, privacy or regulatory requirement. Deciding whether it fits your own obligations is your responsibility.